**Teaching AI as a skill, not only providing it as a tool**

Preparing students to work with AI matters as much as any one product a university builds on the technology. That was the original bet behind a campus-wide Claude deployment whose leader called AI "a life skill" and said it is "a skill we teach them to use well" rather than just a tool handed to the community. The view belongs to Jeff Rubin, Syracuse University's Senior Vice President and Chief Digital Officer, as quoted in Anthropic's customer case study.